`Couldn't finish logging out.` is the message Claude Code shows when a logout does not complete. The message says what to do with the credentials file, so delete or empty that file as instructed. Afterward, check whether the message includes a link. If it does, use the link to revoke your login.